The stream-before-send shell loop in Anthropic's `ant` CLI opens `ant beta:sessions:events stream`, sends a message to a Claude Managed Agents session (beta), and reads events until the session goes idle or terminates. It suits interactive exploration and demos. Application code belongs in the SDK instead when it has to react to `agent.tool_use` or `agent.custom_tool_use` events, reconnect after a dropped stream, or remove duplicates by comparing against `events.list`.